`session.status_idle|session.status_terminated) break ;;` is the exit branch of the interactive session loop in Anthropic's `ant` CLI, the shell loop that reads a Claude Managed Agents session's (beta) event stream:

```sh
case $(jq -r .type <<<"$event") in
  session.status_idle|session.status_terminated) break ;;
esac
```

Either event type ends the loop. The branch looks only at the type, so the very first idle status triggers it. That includes an idle session that is waiting on the user, such as one with a call paused for approval.